Over 50 technical indicators can be queried from Claude through a single marketplace plugin, among them VWAP, Bollinger Bands, moving averages, MACD and RSI. Tools exposed by the plugin carry names such as `BBANDS`, `ATR`, `CCI`, `CMO`, `BOP`, `APO`, `AROON`, `AROONOSC`, `ADX`, `ADXR`, `AD` and `ADOSC`. The plugin in question is the Alpha Vantage MCP Server.